An upload ended in a server error, the version turned out to be stored, and still members cannot use the plugin's skills. Two explanations come first: the content scan of that version and the installation settings of the plugin. With both excluded, suspect an unfinished skill registration, which no Claude Plugins API field reveals and which various upload failures can cause. For a plugin that is not pinned, the cure is the same re-upload procedure used for `registration_pending`.